An engineer building a tutoring product wants a panel showing only the files tied to one session. His current workaround adds the session's ID to filenames and searches the full inventory for that text.

List Files (`GET /v1/files`), in the Claude API's beta Files API, filters this directly. Its optional `scope_id` query parameter returns only files associated with the specified scope. A scope is the context in which a file was created, such as a session, so he passes the session ID:

```bash
curl "https://api.anthropic.com/v1/files?scope_id=$SESSION_ID" \
    -H 'anthropic-version: 2026-10-21' \
    -H "Authorization: Bearer $ANTHROPIC_API_KEY"
```

`$SESSION_ID` stands for the ID of the session he wants. Matching files arrive as metadata objects in the `data` array, and he can stop encoding session IDs in filenames.